Better stewardship of money was what one food bank leader expected to gain from Claude, stating, "I'm going to be a much better steward of dollars as a result of this capability." Looking ahead, he forecast that the greatest impact would come from new and impactful work that would otherwise have been out of his reach. Anthropic's case study attributes both forward-looking remarks to Montgomery County Food Bank President and CEO Scott Burns.